If a managed domain allowlist in the Claude Code sandbox stops granting access on v2.1.283 or later, check the deny list. Claude Code holds back `network.allowedDomains` for as long as `network.deniedDomains`, or even one entry in it, is invalid. Filesystem rules work the same way: `filesystem.allowRead` and `filesystem.allowWrite` are both held back when there is an invalid value or entry in either `filesystem.denyRead` or `filesystem.denyWrite`. Repairing the deny list in the managed `sandbox` block is what ends the suspension.